**A blocked invitation and an unblocked calendar event**

Claude may be refused a meeting invitation in Outlook mail and still be able to reach the matching calendar event. The invitation counts as email, which the local Microsoft 365 connector in Claude Desktop checks for listed Microsoft Purview sensitivity labels, while the event is a kind of content the check skips. Teams messages, meeting transcripts, SharePoint list items, and SharePoint site pages are skipped as well. The setting with these limits is the connector's label list, `sensitivityLabels`.